**Mistyped a slash command and nothing ran. Bug?**

*Claude Code used to guess what I meant when I fat-fingered a slash command and hit Enter. Now it just tells me about the typo.*

That is intended. As of Claude Code 2.1.236, released on August 19, 2026, pressing Enter on a misspelled slash command reports the problem rather than executing the nearest fuzzy match. The same applies to a command that isn't available in the current session: you get told, and no similar-looking command runs in its place. Shortcuts were not removed, though. Typing a prefix of a command, or one of its aliases, still runs it.